**`plugin_notification` (Notification type)**

`plugin_notification` is a matcher value for Claude Code's `Notification` hook event. It fires when a mod raises a notification with `$.ui.notify`. A mod is a plugin that registers hooks as JavaScript functions, which Claude Code calls in its own process. In the hook's input, `title` is the mod's name unless the mod set one.